`messages`, when rebuilt by hand in a loop around `client.beta.messages.tool_runner()`, has to receive the full `message.content`. This matters once the runner in the `anthropic` Python SDK 1.x uses server-side compaction, enabled by `betas=["compact-2026-01-12"]` and a `compact_20260112` edit in `context_management`. The content can then carry compaction blocks, and those blocks belong in the rebuilt list together with everything else. The requirement concerns loops that construct `messages` themselves.